`isDesktopExtensionEnabled` and `isDesktopExtensionSignatureRequired` are boolean MDM keys for Claude Desktop, deployed by plist or registry. The first allows desktop extensions and was renamed from `isDxtEnabled`. The second requires signed extensions and was renamed from `isDxtSignatureRequired`. Both belonged to the baseline managed configuration, the set of keys listed as the baseline under Claude Desktop v1.3036.0 (2026-04-16).